**I've been shipping agents for a while and slides don't teach me much. My understanding is that both Letta and Browserbase actually demo their products in Anthropic's Claude Opus 4.8 webinar. Is that correct?**

That is correct. "Building Agents with Claude Opus 4.8: Live Demos with Letta and Browserbase," an on-demand webinar from Anthropic, includes two live product demos. Letta and Browserbase each show how they have integrated Claude Opus 4.8 into their products, and Anthropic's description says the demos come "with real workflows and results." The speakers from those companies are Charles Packer, CEO and co-founder of Letta, and Shrey Pandya, growth engineer at Browserbase.